**I figured a Claude API key always tells the API which workspace I'm in. I've got a personal key scoped to the organization, so is the key alone enough from Python?**

For that kind of key, you have to name the workspace yourself. When the API key you use with the Anthropic Python SDK is a personal key or a service account key scoped to the organization, set the workspace ID in the `anthropic-workspace-id` request header. The SDK has a per-request option for selecting the workspace, described under "Select a workspace" on the Developer API keys page. API keys are also not the only way to authenticate: Workload Identity Federation is another authentication option.